Before a second Claude Platform workspace sends real traffic to a bucket that a first workspace is already using, check with your Anthropic account team. Fresh objects in that bucket are no proof that the second workspace's bucket selection is active. This exception to the usual test applies in the Enterprise Frontier Safeguards beta whenever the bucket chosen under **Sealed Safety Data storage**, where Anthropic sends encrypted prompts, responses and model reasoning, already receives another workspace's data.